**Did Anthropic build the K-12 teacher skills entirely on its own?**

Not entirely. According to the README of the anthropics/k12-teacher-skills repository, materials there were co-developed by Anthropic and Learning Commons where noted. The qualifier matters: the co-development credit applies to the materials marked that way, and it isn't stated as covering every file. The two organizations collaborated with a twofold aim, which was to help Claude create classroom materials that are grounded in academic standards and that follow best practices from learning science research. The Learning Commons name also appears on the Knowledge Graph Claude connector that the skills are written to use.